A legal operations manager is setting up Claude for a company's disputes team and wonders where it will find the team's theory of the case and its writing conventions when someone asks for part of a brief. In Anthropic's claude-for-legal repository, the brief-section-drafter skill of the litigation-legal plugin answers with a fixed location. Its first step tells Claude to load the case theory and house style from this file:

```
~/.claude/plugins/config/claude-for-legal/litigation-legal/CLAUDE.md
```

Claude then follows the skill's workflow and drafts in the house format, tone and citation style, keeping the text consistent with the theory. The output is a draft of the requested brief section, and the skill tells Claude to flag every place where a fact or a cite needs verification, so a reviewing lawyer can see what remains to be checked.